Learning about new files without altering the bucket is the goal when setting up alerts for Enterprise Frontier Safeguards (beta) on Amazon S3, as Anthropic doesn't recommend editing the Case bucket's notification settings. The prefixes to watch are `review-cases/` for Safety Cases, which are requests to investigate messages, and `review-notices/` for Safety Notices. One approach diffs consecutive scheduled listings made with `ListObjectsV2`. The other turns on AWS CloudTrail data events for the two prefixes and uses an Amazon EventBridge rule matching `PutObject` and `CompleteMultipartUpload`.